An alert lands on a risk officer's screen in the morning: a portfolio has gone over one of its limits. She knows that something tripped the check, but she still needs to learn why. Anthropic's guide "The AI investment firm" describes how leading firms divide this work. Whether a position breaches a risk limit is a rule-based calculation with exactly one right answer, so it runs as deterministic code, where the same data always gets the same answer. Claude can write that program. When the program flags a problem, such as a limit breach, Claude looks into it and explains which trades caused it. So the program raises the flag, and the risk officer gets from Claude an account of the trades behind the breach.